Say Claude calls a tool that takes a `city` string, and your Go handler needs that string in a struct field. The Claude Go SDK does not hand it over parsed, since `block.Input` is only a `json.RawMessage`. Declare a struct with a matching `json` tag and unmarshal the call's raw JSON into it. On the `anthropic.ToolUseBlock` variant, the raw JSON comes from `variant.JSON.Input.Raw()`.

```go
// variant is an anthropic.ToolUseBlock
var in struct {
    City string `json:"city"`
}
if err := json.Unmarshal([]byte(variant.JSON.Input.Raw()), &in); err != nil {
    log.Fatal(err)
}
```